"Reasoning lost by routing" is the reporting category for `model_binding_mismatch` entries on an older Claude model's turns. The entries mean that the conversation went to a model unable to read its thinking blocks, which is not a harness bug. Count the conversations and turns affected and list them beside the prefix breaks, as a separate figure, so the owner can decide. The resolution is a routing decision, and editing the history is no part of it.